**Q: Can Claude Code really keep working overnight? Any example with times?**

Kai Zhou, a staff software engineer at the autonomous driving company Nuro, described one such run in Anthropic's August 7, 2026 article on auto mode. "The other day, I kicked off an agent at 10 p.m. and it kept running until 5 a.m.—and it gave me three PRs in the morning," he said. PRs are pull requests. The agent ran in auto mode, the Claude Code setting in which a classifier evaluates each action so that the user is not asked to approve every command. Zhou credited the setting directly: "I think it's pretty impressive. Only auto mode enables this kind of workload."